A developer has already signed in to Anthropic from his terminal and has no plain key handy. He wonders whether a workshop app can use another kind of login, and whether he must paste anything into its web page. The Research Desk app, a Claude Managed Agents workshop in the anthropics/cwc-workshops repository, accepts several options. Its server resolves its credential from any of these:

- `ANTHROPIC_API_KEY`
- `ANTHROPIC_AUTH_TOKEN`, for `sk-ant-oat0…` bearer tokens
- Workload Identity Federation environment variables
- an Anthropic CLI profile

His CLI profile is therefore one of the supported routes. As for the web page, the browser never handles a key. This matches the workshop's design, in which a long-lived server holds the credential and orchestrates the agent sessions.